**Answering questions whose facts are spread over several documents**

Some questions have no answer in any one document. "Which locations are connected to people who flew on Apollo 11?" needs person→mission edges found in one text, person→location edges found in another, and person nodes unified so that those edges meet. The Claude Cookbook's knowledge graph guide, written in Python, handles such multi-hop questions by selecting the relevant portion of the graph, printing its edges as plain-text triples, and sending them to `claude-sonnet-5-5` as prompt context. This step is the serialization of a subgraph back to Claude.